**Old sessions piling up on staff machines**

Engineers at a robotics lab have months of finished chats, tasks and coding sessions cluttering Claude Desktop. Henrik, who manages the workstations, asks people to tidy up every quarter, and few do.

Claude Desktop on 3P (third-party mode) has session retention keys in the Limits category of its managed configuration, one period per kind of session:

- `chatSessionRetentionDays`: Chat retention period
- `taskSessionRetentionDays`: Task retention period
- `codeSessionRetentionDays`: Code retention period
- `codeSessionRetentionIncludeSshAndWsl`: Delete idle SSH and WSL Code sessions

All four also work with the Admin Console. The task key was renamed: before version 19.28495.0 it was `coworkSessionRetentionDays`, which Henrik may find in an older profile. Since the lab's engineers work over SSH, the fourth key concerns them too.